**I've built plenty of React Native apps, and my habit with any event-based SDK is to register listeners once near the root and remove them on teardown. Does the Zoom plugin recommend the same thing for the Video SDK?**

Yes, your habit matches two of the three steps. The partner-built Zoom plugin, published in Anthropic's knowledge-work-plugins GitHub repository, describes this pattern for React Native Video SDK apps:

1. Register listeners once, near the app or session root.
2. Map event payloads to typed state updates.
3. Keep cleanup code that removes the listeners on unmount or leave.

The step you didn't mention is the middle one: the data that arrives with each event is converted into a typed update of your app's state. Note also that cleanup covers two cases, unmounting and leaving the session.